**Copying agent transcripts to external storage**

Session history can outlast a recycled pod if a copy of `/data` is kept outside the pod. In the Claude Agent SDK Kubernetes hosting cookbook, this design leaves local disk as the first place each write goes; external storage serves as a mirror, and a `mirror_error` isn't fatal. It isn't ready out of the box, because `server.py` still lacks the small hook it needs. The notebook covers the method under the heading "Making it production-ready", and the SDK component that performs the mirroring is `SessionStore`.